**The `custom_jurisdictions` block**

`custom_jurisdictions` is the block of `compliance-tracker.yaml` where the entity-compliance skill, in Anthropic's claude-for-legal corporate-legal plugin, stores the user's answers about a jurisdiction missing from its reference table. A definition saved here applies to all entities in that jurisdiction, and future `--init` runs and entity additions use it automatically.

```yaml
custom_jurisdictions:
  - jurisdiction: "[State / Country]"
    jurisdiction_type: "[US state / Canada province / EU member state / other]"
    filings:
      - type: "[filing type]"
        due_basis: "[fixed: MM-DD / anniversary month / other description]"
        typical_fee: "[amount or unknown]"
        notes: "[any other relevant information — e.g., local agent required, filing in local language]"
    added_by: "manual"
    added_date: "[date]"
```